An engineer setting up an automated deal briefing finds that outside logo services are unreachable from his environment, and he has no API keys for them anyway. He still wants real brand marks on the slide.

The funding-digest skill in S&P Global's plugin uses the `simple-icons` npm package as the first tier of its logo pipeline. According to the skill, the package bundles 3,300+ brand SVGs and works entirely offline, with no API keys and no network calls.

The icons come as SVG files while the skill saves logos as PNGs, so it installs a second package, `sharp`, to handle the SVG-to-PNG conversion:

```bash
npm install simple-icons sharp
```

Once both are installed, the icon lookup runs against the bundled files. Companies missing from the package get an initial-based logo drawn with `sharp` instead.